**Q: I figured "Archive" on a Claude Enterprise MCP tunnel is like archiving an email, so we can restore it later. Right? And where's the button?**

That assumption is wrong. Archiving an MCP tunnel is permanent, and it disconnects the clusters and hosts that serve the tunnel.

An Owner or Primary Owner performs it in claude.ai. They go to **Organization settings > Tunnels** (https://claude.ai/admin-settings/tunnels), open the tunnel's page, open the three-dot menu at the top of that page, and choose **Archive**.

Archiving is the third step of removal, after the connectors are removed and the tunnel stack is stopped on every install. The Owner should revoke the tunnel's tokens on the same page just before selecting **Archive**.